**We're consolidating services from several old Opus versions onto Claude Opus 5.6. Is there one list of beta headers to delete?**

The list depends on each service's starting model:

- **Claude Opus 4.7 or 4.6:** Remove any header that you send for the 1M token context window. Claude Opus 5.6 serves the full window without one.
- **Claude Opus 4.5:** Remove `interleaved-thinking-2025-05-14` and `effort-2025-11-24`.
- **Claude Opus 4.1:** Remove `interleaved-thinking-2025-05-14`, `token-efficient-tools-2025-02-19`, and `output-128k-2025-02-19`.

Services from Claude Opus 4.5 or 4.1 may also send `fine-grained-tool-streaming-2025-05-14`. That one gets replaced: set `eager_input_streaming: true` on each user-defined tool that needs fine-grained streaming.